The text editor tool on the Claude API has no pricing scheme of its own. Input and output tokens are charged at the standard rates of whichever Claude model handles the request. Its one tool-specific cost is a block of extra input tokens added on top of the base tokens. For `text_editor_20250728`, the block is 974 tokens with Claude 4.7 and later models and with Claude Mythos Preview, and 745 tokens with Claude 4.6 and earlier models.